`ids[]` is an optional query parameter, an array of strings, on the Claude API's List Workspaces endpoint (`GET /v1/organizations/workspaces`). It narrows the response to the Workspaces whose IDs are supplied, up to 100 of them. The filter does not override `include_archived` or `include_default`, the booleans that admit archived Workspaces and the organization's default Workspace. IDs of Workspaces that the caller can't list are left out of the response.